A startup founder watched her contractor get Zoom's example transcription app running in an afternoon. She now asks whether it can go to paying customers next week as it stands, and what would still be missing.

The Zoom plugin for Claude, in anthropics/knowledge-work-plugins, gives a direct warning in the "Samples Validation" reference of its Scribe skill. Zoom's scribe-quickstart is an app demo, and it is not a complete production reference for three things:

- job retry policy
- durable queues
- transcript storage

The sample still has value. The same reference says it confirms that a Node/Express proxy is a valid implementation model for Zoom Scribe. The founder should budget separate design work for how jobs get retried, how queued work is kept durably and where transcripts are stored, because copying the quickstart does not settle those decisions.